A facilities coordinator at a large campus wants staff to pick one of 140 rooms from a menu in chat, read a long booking notice, and see the details laid out in columns. Her contractor has to find out whether each piece fits.

The Zoom plugin's message card reference, part of the team-chat skill in anthropics/knowledge-work-plugins, gives the numbers for Zoom Team Chat chatbot cards. A `dropdown`, which is a select menu, holds at most 100 options, so 140 rooms exceed it and the list must be cut down. Message text is limited to 4,096 characters, which caps the notice. In a `fields` component, which shows key-value pairs in columns, the key is limited to 256 characters and the value is separately limited to 256 characters.

```javascript
{
  "type": "dropdown",
  "select_items": [
    { "text": "Option 1", "value": "opt1" },
    { "text": "Option 2", "value": "opt2" }
  ]
}
```